Running many model calls at once has tripped rate limits for Aisha before, and she does not want a large comparison to start without her say on its size. The eval-audit-and-sweep skill in Anthropic's anthropics/cwc-workshops repository includes a check-in before launching. Claude is told to use `AskUserQuestion` and confirm everything in one pass: which models the user has access to, how many examples to run per cell of the sweep grid (a cell is one combination of model and parameters), how many trials to average over, and a concurrency cap if the user is worried about rate limits. The cap is conditional on that worry, which Aisha has. Her examples, trials and cap are all settled in that single check-in, before the sweep begins.